**`iam.serviceAccounts.actAs` in a Claude Tag Google Cloud connection**

`iam.serviceAccounts.actAs` is a Google Cloud permission that would let Claude attach a service account to a workload it can create. Google's **Service Account User** role (`roles/iam.serviceAccountUser`) includes it. For a Claude Tag Google Cloud identity connection, grant it to neither the federated identity nor the service account, because code running as a service account could obtain a Google credential that works outside Claude. Leaving it out costs nothing in the form where Claude acts as a dedicated service account, since that form works without this permission.